This class can't serve as a schema for Claude structured outputs in the Java SDK:

```java
static class Note {
    @JsonIgnore
    public String body;
}
```

Its only `public` member is excluded by `@JsonIgnore`, so nothing remains for the JSON schema and a validation error results. An entirely empty class fails in the same way. So does a class that relies on non-`public` members when none of them has `@JsonProperty`, and so does a `Map`-typed field, whose `"properties"` comes out empty. All four cases break one requirement, which is that each class must define at least one property.